**Q: How do I see which model a subagent is really using right now?**

Run `/tasks` in Claude Code. The subagent has a row in that list, and the row names the model it's running on. If an effort level has been set for that subagent, the row shows that too; with none set, only the model appears.

The model display needs Claude Code v2.1.242 or later, so update if you're on an older release. Checking the row is useful because a subagent's model can come from several places, including a parameter Claude passes at launch, the `model` field in the definition, and the `CLAUDE_CODE_SUBAGENT_MODEL` environment variable.